**Where does the Claude Frontier Academy material come from, and what level is it pitched at?**

Anthropic says the Academy is built from its own work deploying Claude inside the world's largest enterprises and the professional services organizations that serve them. The level is set by Anthropic's own staff: the program trains people the way Anthropic's engineers learn, and to the standard of those engineers. The intended result has two parts. People who complete the training should be able to lead the hardest Claude work, and they should be able to spread those skills across their organizations. Participants are nominated by their organizations, and the programs are designed by Anthropic practitioners.